A tabletop-campaign assistant shows game masters how large each prompt was. With a 200k-token world bible in the prompt cache and a 50-token question about a dragon, the counter reads 50.

The counter displays `input_tokens`, and on the Claude API that field covers only tokens that come after the last cache breakpoint. Cached content is reported in two other fields: `cache_read_input_tokens` for tokens read from the cache and `cache_creation_input_tokens` for tokens being written to it. The full figure is their sum:

```text
total_input_tokens = cache_read_input_tokens + cache_creation_input_tokens + input_tokens
```

For this request, the response shows `input_tokens: 50` while the total input is 200,050 tokens. Whenever content is cached, `input_tokens` is typically much smaller than the total, so the counter should use the formula.